Choosing a KMS key from a list is optional during customer-managed encryption key (CMEK) setup on Claude Platform on AWS, and it calls for `kms:ListKeys` and `kms:DescribeKey`. Attaching the key to a workspace has its own requirements for the IAM principal you sign in with. On the key, grant `kms:Encrypt`, `kms:Decrypt`, and `kms:DescribeKey`. For the workspace, grant either `aws-external-anthropic:CreateWorkspace` or `aws-external-anthropic:UpdateWorkspace`.